A developer who wants one product definition but separate third-party logins for every user can split the two concerns across resources in Claude Managed Agents (beta). The product is modeled at the level of the `agent` resource, and users are modeled at the level of the `session` resource. What makes the split possible is the vault, a bundle of one end user's credentials whose reference is supplied session by session.